**Q: I gave my PostToolUse command hook a generous timeout, so it should survive a Ctrl+Enter interrupt in Claude Code, right? It still gets killed.**

The `timeout` setting doesn't protect it here. When `Ctrl+Enter` ends the turn during a tool call and the tool finishes, `PostToolUse` hooks have 10 seconds. Once that window closes, Claude Code kills any command hook (a hook that runs a shell command) that is still running, whatever its `timeout` says.

To let a longer command hook finish, run it with `async: true`. That comes with a trade-off: an async hook can't block or rewrite the tool's result. It suits work that only needs to complete, and it doesn't suit a hook whose job is to change what Claude receives.